**No residency constraint? The endpoint without the premium**

With no fixed requirement about where data is processed, a developer calling Claude through Google Cloud's Agent Platform can get two benefits from one choice. Requests may run in whichever region has capacity, which gives maximum availability, and Claude 4.5 and later models avoid the 10 percent premium charged on multi-region and regional endpoints. That choice is the global endpoint, the recommended type on Claude Models on Google Cloud (Google managed). SDK clients select it with the region value `"global"`, and cURL requests use the host `aiplatform.googleapis.com`.